**Q: I've got a plain request with no tools that needs a little arithmetic. I set `between_tools` on Claude Sonnet 5.5 and added a "think first" line to the prompt, but accuracy didn't move. Why not?**

When a request has no tools, `thinking: {"type": "between_tools"}` makes Claude Sonnet 5.5 reply without thinking beforehand. A system prompt line such as this one does nothing in that mode:

```text
Think the problem through before you answer.
```

On JSON tasks that take a few steps to work out, such as totaling figures or ranking items, accuracy under `between_tools` is lower as a result. Send these Claude API requests with adaptive thinking. There, placing the line at the end of the system prompt makes Claude Sonnet 5.5 think before answering more often.